An assistant principal notices that staff treat AI as a single step: type a request, copy the answer, move on. He wants a simple frame for what should happen before and after that step. The Claude Academy course AI Fluency for K-12 Educators offers one, the Delegation-Diligence loop, described as the outer loop that frames every AI interaction. On the front end is Delegation: the educator decides upfront what is right to hand off, meaning the right task, the right tool and the right data. On the back end is Diligence: the educator takes responsibility for what comes back. For his staff, that means asking first whether a job such as summarizing survey results belongs with AI, and afterward validating the summary and standing behind it.